**Reading role names and using GA admin methods in Ruby**

Ruby code that reads the `name` of a role-based access control (RBAC) role is using a deprecated field: the Anthropic Ruby SDK deprecated it on 2026-10-07 in 1.77.0, the release that gave RBAC roles `display_name`. Generally available methods for RBAC, as well as for analytics and spend limits, followed on 2026-11-02 in version 2.4.0. In that later release External Keys and Workspaces each gained a `user_profile_id`.